Remote Control is a Claude Code feature that lets you start or drive a session from claude.ai/code or the Claude mobile app. Claude itself runs on your own machine, in the CLI, Desktop, or VS Code. It is best for steering in-progress work from another device. To set it up, run either of these:

```
claude remote-control
```

```
/remote-control
```